Asking for a weekly growth brief does not authorize Claude to answer reviews in the owner's name. Under Anthropic's Small Business plugin, each drafted reply must be read by the owner individually before it goes public. Win-back messages to customers who have gone quiet are also kept out of the brief: when that list looks worth pursuing, the owner is directed to `/reactivate`. Both instructions are part of the `marketing-monday` skill's customer-feedback step.